Case-insensitive comparison is the recommended way to check enum values returned through structured outputs on Claude Mythos Preview and Claude models at version 5.5 or lower. An enum is the set of allowed values listed under the JSON Schema `enum` keyword, and these models can return one of those values with different capitalization. A second rule applies at design time: avoid enum values that differ only in capitalization, such as `"Open Ticket"` and `"Open ticket"` in the same list.